**Onboarding a junior dev onto our file-editing agent**

*I'm handing our Claude API text editor tool integration to a new hire next week. What habits should I make sure they pick up?*

Five practices cover it for `str_replace_based_edit_tool`, the Anthropic-defined tool that lets Claude view and modify text files through your application:

1. **Clear context:** prompts should say which files to examine or which issue to address.
2. **Explicit file paths:** spell them out, particularly when several files or directories are in play.
3. **Backups before editing:** your application copies a file before Claude changes it.
4. **Careful unique replacement:** `str_replace` needs an exact match, so confirm there is exactly one or return an error.
5. **Verification:** after a change, run tests or check that the code still works.

The first two concern prompt writing. The other three live in your application code.